**Worked example: planning an iOS app with Zoom Contact Center chat and video**

A developer wants to add chat and video to a native iOS app through the Zoom Contact Center SDK for iOS. The guidance applied here comes from the `contact-center/ios` skill in the partner-built Zoom plugin, which is published in Anthropic's `anthropics/knowledge-work-plugins` repository.

The plan starts with the SDK names that the skill gives. The manager object is reached this way:

```swift
ZoomCCInterface.sharedInstance()
```

`ZoomCCContext` is the context type, and `ZoomCCItem` represents items. Of the four services that the skill lists, this app needs `chatService` and `videoService`, and it has no use for `zvaService` or `scheduledCallbackService`.

Next the developer checks the draft plan against the skill's "hard guardrails", its list of firm rules. The draft forwards only two app lifecycle calls to the SDK, `appDidBecomeActive` and `appWillTerminate`. That is incomplete, because the guardrail names four calls to forward:

- `appDidBecomeActive`
- `appDidEnterBackgroud`
- `appWillResignActive`
- `appWillTerminate`

The developer adds the two missing calls and notes that the skill writes `appDidEnterBackgroud` with that spelling. The revised plan now sets `ZoomCCContext` ahead of any chat or video channel operation, initializes both channels from items, and passes all four lifecycle calls on to the SDK.